Hiroshi, a sales engineer, picked the wrong organization's history while importing into Claude Desktop on third-party (3P). He wants it gone, but he has already continued two of the imported chats.

He can undo it from **Settings > Import & export** by clicking **Remove** beside the entry under **Import history**. He should weigh that first, because **Remove** can't be undone. It deletes the sessions the import brought, along with anything added to those sessions since, so his follow-ups in those two chats would go too. It can also delete the projects the import made and the designs and slide decks it brought. In Claude Desktop 20.24353.0 or later, a project in which he started a chat, task, or Code session is kept.